**Review checklist for a drafted BUILD_PLAN.md (riv2025 long-horizon coding agent demo)**

The questions below test a draft against `prompts/BUILD_PLAN_TEMPLATE.md` in anthropics/riv2025-long-horizon-coding-agent-demo, an archived AWS re:Invent 2025 repository whose code is provided as-is.

**Does the draft follow the template's shape?** The plan is an XML-style `<project_specification>`. Look for, among others, `project_name`, `overview`, `technology_stack`, `infrastructure`, `api_contract`, `core_data_entities`, `pages_and_interfaces`, `core_functionality`, `aesthetic_guidelines` and `final_integration_test`. Inside `technology_stack` sit `frontend_application`, `data_layer` and `build_output`, and inside `infrastructure` sit `cdk_stack`, `cdk_testing` and `database_design`.

**Are stack departures flagged?** The pipeline natively handles React + Vite (output in `dist/`), AWS Lambda + API Gateway, DynamoDB and CDK. A draft that picks Next.js, PostgreSQL, ECS or another alternative should say which workflows or IAM policies would need adjustment.

**Is `api_contract` complete?** The template ranks it as the most important element for preventing contract mismatches. It needs the `shared/` directory structure, entity schemas with fields, types and validation rules, request and response types per endpoint, and a route map of method, path, request type and response type.

**Are the CDK tests specified?** They should check resource counts, resource properties such as a Lambda runtime, and IAM policies. Their location is `infrastructure/test/`, and their library is `aws-cdk-lib/assertions`.

**Is the design exact?** Words like "modern" or "clean" in `aesthetic_guidelines` should give way to hex values and pixel sizes, which the template says the demo's agent follows better. Accessibility requirements belong there too.

**Are there 8-12 scenarios in `final_integration_test`?** Each end-to-end scenario lists a workflow description, step-by-step actions and expected outcomes per step. They serve as the agent's acceptance criteria and guide test writing.